**For Owners: adding a tunneled MCP server as a custom connector in claude.ai**

You hold the Owner or Primary Owner role in a Claude Enterprise organization, and an engineer has deployed an MCP tunnel. Members reach each MCP server behind it through one custom connector, which you add.

**What you should have received**

* The connector URL. It combines the route name, the tunnel domain shown on the tunnel's page, and the server's path, for example `https://docs.abc123.tunnel.anthropic.com/mcp`.
* The authentication settings to select.
* An OAuth client ID, if there is one.

If the engineer deployed another install of an existing tunnel, servers that already have a connector need nothing from you.

**One question to ask first**

Is the OAuth authorization server inside the company network, or does its source-IP allowlist block Anthropic? If neither applies, go to the steps. Otherwise, use this table:

| Authorization server has | What to do |
| --- | --- |
| No route on the tunnel | Set up OAuth sign-in instead of the steps below |
| A route, no split metadata | Set the Tunnel OAuth configuration instead of the steps below |
| A route and split metadata | Use the steps below, after the check that follows |

In the last case, `authorization_servers` in the MCP server's `/.well-known/oauth-protected-resource` must list that route's hostname. If it's missing, the document needs an edit, or sign-in can fail.

**Steps**

1. Open **Organization settings > Connectors** and click **Add** or **Add connector**.
2. Select the custom connector option, and **Web** if a type is requested.
3. Enter the URL, check or enter the name, and choose the authentication settings.
4. Keep **Tunnel OAuth configuration** off and click **Add**.